An existing pub-quiz checker on Claude Opus 4.5 needs one letter per question, yet replies arrive as full sentences.

A prefill fixes this on that model (`claude-opus-4-5-20251101`, deprecated on Anthropic-operated platforms). A prefill is an `assistant` message placed last in `messages`, which Claude continues. Ending it right before the letter makes the letter come first, and `max_tokens=1` stops the response there. In Python:

```python
import anthropic

message = anthropic.Anthropic().messages.create(
    model="claude-opus-4-5-20251101",
    max_tokens=1,
    messages=[
        {
            "role": "user",
            "content": "What is Latin for ant? (A) Apoidea, (B) Rhopalocera, (C) Formicidae",
        },
        {"role": "assistant", "content": "The answer is ("},
    ],
)
print(message)
```

The response's `text` is only the letter, `C`, and `stop_reason` is `max_tokens` because the limit ended the response after one token. A longer answer needs a higher `max_tokens`. Only Claude 4.5 and earlier models that aren't retired accept a prefill; other models return a 400 error.